Research and analysis in the Claude apps should begin with a clearly defined research question and clearly defined focus areas. Stating both at the start is Anthropic's best practice for using your plan's message allocation efficiently on this kind of work. That allocation is the number of messages you can send, and it varies with your Claude plan. A clear opening avoids vague queries that may require clarification.